A researcher wants to know how fast each model writes once it begins. Her notebook divides output tokens by the total elapsed time of each run, and the model that happened to hit several overload errors looks far slower than the rest.

The eval-audit-and-sweep skill's audit checklist, published in Anthropic's cwc-workshops repository, gives a narrower formula for output-tokens-per-second (OTPS):

```
OTPS = output tokens / (TTLT − TTFT)
```

TTFT is time-to-first-token and TTLT is time-to-last-token, both taken from the successful attempt, so the interval covers the decode phase only. Using total wall-clock time pulls in prefill, retries and queueing, which mixes throughput with everything else. The checklist says this systematically penalises whichever configuration ran into more transient errors.